# Questions from a Claude Desktop SSH rollout review

**SSH remote sessions are turned on. What can we control now?**
An administrator of Claude Desktop has three areas to work with. You can give users ready-made SSH connections, control where their Code sessions run, and limit the files they download from a host.

**Our ready-made connections are written as a JSON array. Does that carry over to other formats?**
The `sshConfigs` key holds those connections, and its form changes with the delivery method. A `.mobileconfig` or registry policy needs the array written as a JSON string. A bootstrap response nests the key inside the `codeSurface` object:

```json
{
  "codeSurface": {
    "sshConfigs": [
      {
        "id": "build01",
        "name": "Build server",
        "sshHost": "build01.dev.example.com"
      }
    ]
  }
}
```

In a bootstrap response, `sshConfigs` is also among the keys that require user consent.

**What happens when someone opens an HTML file?**
From Claude Desktop 19.56994.0 onward, most HTML files open as a preview by default. Any scripts in the page run the moment the user opens it.

**Can we stop those scripts?**
For SSH remote sessions, yes. Set `disableRemotePreviewScripts` to `true` on the device, and HTML previews in those sessions no longer run the scripts in the previewed file. The key goes in Claude Code managed settings.

**Is there a risk in adding a key to Claude Code managed settings?**
Yes. New Claude Code managed settings can replace Claude Desktop's policy, including the sandbox. The warning matters for `disableRemotePreviewScripts`, and equally for `disableDesktopLocalSessions`, the key that turns off Code sessions on the device, when it is placed in those settings.